Split enforcement and limit bypass are interaction patterns that the Configuration Interaction Audit, part of the Claude Security plugin for Claude Code, tells Claude to check. Split enforcement is a check configured on one entry path while another option opens a second path to the same handlers without that check. Limit bypass is a limit enforced on the primary path while another option enables an alternate path that lacks it.